**How long should `SKILL.md` be?**

**Q:** Is there a size guideline for the main file of an Agent Skill? Mine is around 900 lines, and most of it is API reference tables that I really do need.

**A:** Yes, and yours is over it. The Agent Skills specification recommends keeping `SKILL.md` under 500 lines and 5,000 tokens. That file should hold just the core instructions the agent needs on every run.

You don't have to throw the tables away. When a skill legitimately needs more content, move the detailed reference material into separate files in `references/` or a similar directory. Your API tables are good candidates. Then state in `SKILL.md` when the agent should load each of those files.